The `zoom-meeting-sdk-ios` skill is one of the skills in the partner-built Zoom plugin for Claude, which is kept in the anthropics/knowledge-work-plugins repository on GitHub. Its definition file is `partner-built/zoom-plugin/skills/meeting-sdk/ios/SKILL.md`. The skill deals with the Zoom Meeting SDK for native iOS apps, and its instruction on when to apply it reads: "Use this skill when building iOS apps with embedded Zoom meeting capabilities."